**Q: Submitted our connector's Claude sign-in option. It now says Live, but I don't see the dialog yet. Broken?**

Probably not, because the change isn't instant. After the status reads **Live**, the **How do you want to sign in?** dialog box reaches your users within about 2 hours. That status for signing in with Claude (beta) appears in the Claude Console: open the app from **OAuth apps** and look under **Connectors** on its **Settings** tab.

Where you check matters too. The dialog box shows on claude.ai, including in a phone's browser, and in Claude Desktop. It doesn't appear in the Claude mobile apps on any plan, or when a Team plan Owner adds the connector for the organization. On the Enterprise plan, it appears only on your connector's test page.